Few-shot example sets, the samples included in a prompt to steer output, can be improved with Claude's own help. A developer working with current Claude models, including Claude 4.6 and later models and Claude Haiku 4.5, has two requests available. One asks Claude to evaluate the existing examples for relevance and diversity. The other asks Claude to generate additional examples based on the initial set.